A library-catalog tool runs an agent on the Claude API that merges duplicate book records over about forty turns. The prompt tells it to write a full recap after each merge, which seemed harmless at a few hundred words apiece. Long jobs now cost much more than the developer expected.

The recaps are being paid for many times over. In an agent loop, where the application calls Claude repeatedly with the growing conversation, every token the model writes comes back as input on every later turn. A recap written on turn three is billed once as output and then again as input on each turn that follows.

The developer should rewrite the instruction to request only what a librarian will read, such as one line naming the merged records, and drop the recap that merely looks thorough.